**Q: New to all this. If I put my Claude Pro subscription on annual billing, do I have to wait for some window near the end of the year before I'm allowed to cancel?**

There is no window to wait for. After switching a Claude Pro plan from monthly to annual billing, you can cancel the subscription at any time, and you do it from your billing settings. That is the same area, Settings > Billing, where the switch to annual billing begins.

For more on cancellation, read the Claude Help Center article "How do I cancel my paid Claude subscription?" A date worth noting as you plan is your next billing date, which is one year from the day you switched.